**Making someone an owner or membership admin in Claude Enterprise**

Promoting a colleague to owner or membership admin of a Claude Enterprise organization happens in claude.ai organization settings, where administrative roles are handed out. A script that calls the Admin API cannot do it. Once a member has an administrative role, API calls can neither change nor remove that member. For automation that sends invites or updates roles, the Admin API offers exactly two role choices: `user` and `managed`.